A backend developer at a logistics company works all day with Claude Code in her project and wants the assistant to reach the hosted copy of that project too, where the team's bug reports and proposed changes live. She asks whether there is a supported way to link the two.

The GitHub plugin, listed in the Claude plugin marketplace, does this. It connects Claude Code directly to GitHub's platform, and the connection runs through the official GitHub MCP server, the server that GitHub tasks from Claude Code pass through. The listing describes it as the "Official GitHub MCP server for repository management." With the plugin in place, she can interact with GitHub's full API directly from Claude Code, including creating issues, managing pull requests, reviewing code and searching repositories.